Wondering exactly which skills, commands, connectors or agents came with a plugin you added to Claude? Each kind of component has its own grouping on the plugin's page, so you can see what's inside before trying it on a task. Go to claude.ai/customize/plugins/yours, the list of plugins you've added, and open the one you want to inspect.